Someone who has shared several Claude conversations over time and can't remember which ones can check a single log of them. The log is available on Free, Pro, Max, or Ultra plans. To reach it, open Settings > Privacy, look for the section called **Privacy settings**, and click the "Manage" button beside the **Shared chats** entry.